The `/pre-meeting` skill in Anthropic's Claude for Financial Advisors plugin states the rule "Different as-of times are lag, not conflict." Balances from the custodian, which holds the accounts, and balances from a portfolio platform can be stated as of different times. A difference that matches the gap between those times is expected and is not a material conflict. The skill tells Claude to show each figure's as-of date beside it in the prep doc.